A developer who wants a faster, cheaper or more capable Claude model for a request has four tiers to pick from. Ordered by purpose, they cover high-volume work (Claude Haiku), everyday production work (Claude Sonnet), hard problems (Claude Opus) and the toughest challenges (Claude Fable). Anthropic exposes this choice as a single field in the API call: the `model` parameter. Setting it to `claude-opus-5`, for example, sends the request to Claude Opus 5, the current model in the Opus tier.